# Code review: choosing stable keys for plugin usage rows

This Python function processes parsed JSON rows from the Claude API's beta Get Plugin Usage endpoint, `GET /v1/organizations/analytics/plugins`, requested with `group_by[]=rbac_group_id` so that usage is broken out by RBAC group.

```python
def row_key(row):
    marketplace = row["plugin_id"].split("@")[1]
    return (row["plugin_id"], marketplace, row["rbac_group_name"])
```

**Comment 1: do not parse `plugin_id`.** It works today only because `plugin_id` has the same value as `qualified_plugin_name`. A future API version will return the plugin's ID in `plugin_id`, moving it there from `organization_plugin_id`. Read the plugin-and-marketplace string, such as `serena@claude-plugins-official`, from `qualified_plugin_name`.

**Comment 2: handle null.** `qualified_plugin_name` is null when it isn't known, so calling `.split` on that value would raise an error.

**Comment 3: key groups by ID.** `rbac_group_name` is a display name, and it is null when the group was deleted or the name could not be resolved. The stable key is `rbac_group_id`, a tagged identifier (`rbac_group_...`) spelled the same way as in the spend-limits API. That field is present only because the request grouped by it.

**Comment 4: joining to your own plugins.** To match rows against the Plugins API, use `organization_plugin_id`, which carries the same ID. It is null when no plugin of the organization matches or the ID is unknown, and the usage reported for it may include other plugins with the same name.

Revised version:

```python
def row_key(row):
    return (
        row["plugin_name"],
        row["qualified_plugin_name"],
        row["organization_plugin_id"],
        row["rbac_group_id"],
    )
```